**Same bucket, two platforms: EFS storage on Google Cloud Storage**

Customer-owned storage, part of Enterprise Frontier Safeguards (EFS, in beta), places a workspace's Sealed Safety Data in a bucket in your own cloud account. Holding the bucket doesn't give access to the contents: your team can't read Sealed Safety Data.

For a Google Cloud Storage bucket, the outline of the work is fixed. Part 1 is a check of your Google Cloud organization policies, part 2 creates and tests the bucket, and part 3 puts the bucket to use in a workspace. Terraform creates the bucket whichever interface you choose. Console users then connect it in the Claude Console. Admin API users register it beforehand and activate it afterward, working from a Terraform file that an Organization Admin gets from the Claude Console.

Some of the preparation depends on your platform.

**On Claude Platform**, two screens in the Claude Console show whether you can proceed. The Programs page lists Enterprise Frontier Safeguards with a **Configure** button if your organization has access. The Data retention page, with **Organization** selected at the top, offers **Connect storage**, and you should be able to select **Google Cloud Storage** there. When you can't, contact your Anthropic account team before you begin part 1.

**On Claude Models on Google Cloud (Anthropic managed)**, the Organization Admin is identified by a Google Cloud role. The person who gets the setup file and connects the bucket holds `roles/claude.admin` on the Google Cloud project whose organization will use that bucket. Your organization needs access to EFS on this platform too.